**A committed setting has no effect for teammates**

You commit a key to the project's shared settings file, `.claude/settings.json`, and teammates running Claude Code see no difference. One explanation is that Claude Code disregards that key in repository files. Telemetry export variables placed under `env` are a known case: apart from a few off values, the shared file can never apply them. For other keys, look them up in the settings index. A scope other than `Any file` is the sign to check for, and the entry's Scope line notes whether a repository file may nonetheless turn the key off.